A `!123` reference or a merge request URL is how you point Claude Code's `/code-review --comment` at a GitLab merge request (v2.1.257 or later). A bare number or branch name counts as a merge request only when the checkout's origin is on `gitlab.com`. On a self-managed GitLab instance, pass the URL or the `!123` form. The `--comment` flag posts the findings to the merge request through GitLab's `glab` CLI.

```text
/code-review --comment !123
```